**Detach Bundle (Claude Tag API, beta)**

Detach Bundle removes a Claude Tag Bundle from a Slack channel or a Slack workspace that it is attached to. The path names the Bundle with `bundle_id` and the Bundle Target, meaning the attachment itself, with `target_id`.

```
DELETE /v1/organizations/claude_tag/bundles/{bundle_id}/targets/{target_id}
```

Sending the detach again after it has been carried out returns 404.